The prospect-intake skill in Anthropic's Claude for Financial Advisors plugin tells Claude to normalize everything from a prospect's files and accounts into one consolidated view. While doing so, Claude is to flag data-quality problems as it goes rather than silently working around them. The skill lists four: illegible or partial scans, missing cost basis, stale statement dates, and accounts that appear duplicated across files. This work happens in Step 2, Clean the Files.